Two marketers at a small agency disagree about how to organize instructions for their agent. Grace made separate tiny sets for subject lines, greetings and sign-offs, so a single email pulls in all three. Ben wants one giant set called "marketing" that covers email, ads, events and reporting.

Each plan runs into a known scoping problem with Agent Skills, the `SKILL.md` instruction files that load into an agent's context window when they activate. Skills scoped too narrowly force multiple skills to load for a single task, which risks overhead and conflicting instructions, as with Grace's three pieces. Skills scoped too broadly, like Ben's, become hard to activate precisely. The target lies between them: each skill should cover a coherent unit of work that composes well with other skills, such as writing one complete email.